**Q: First authorization against an HTTP MCP server. How do I decide what goes in `scope`?**

Use the priority order that the Model Context Protocol (MCP) authorization specification, version 2026-07-28, says clients SHOULD follow during the initial authorization handshake:

1. If the `WWW-Authenticate` header of the initial 401 response has a `scope` parameter, use it.
2. If `scope` is not available, use all the scopes defined in `scopes_supported` in the server's Protected Resource Metadata document.

The second step has one exception: when `scopes_supported` is undefined, omit the `scope` parameter entirely. As an example of the first step, a 401 whose header includes `scope="files:read"` means your client requests `files:read`, even if `scopes_supported` lists something different.